Two long URNs appear in a teammate's notes at a ferry-timetable company, with no hint of where each goes or whether both are needed. The goal is to let customers' Claude agents sign in to the timetable's MCP server.

Both belong in the authorization server metadata for workload authorization grants, the short-lived JWTs that Claude Managed Agents uses to identify an agent (beta, available by request). Anthropic discovers the token endpoint through the metadata that MCP authorization defines.

```json
{
  "grant_types_supported": ["urn:ietf:params:oauth:grant-type:jwt-bearer"],
  "authorization_grant_profiles_supported": ["urn:ietf:params:oauth:grant-profile:wag"]
}
```

The first value, `urn:ietf:params:oauth:grant-type:jwt-bearer`, is added to `grant_types_supported`. The second, `urn:ietf:params:oauth:grant-profile:wag`, goes in `authorization_grant_profiles_supported`. That one is optional, and its purpose is to advertise that the server supports workload authorization grants.